**How paths in `permissions.additionalDirectories` resolve**

The `permissions.additionalDirectories` setting in Claude Code, which opens directories outside the working directory to Claude, accepts relative paths. Those paths resolve against the directory you start Claude from. Take this configuration:

```json
{
  "permissions": {
    "additionalDirectories": [
      "../shared"
    ]
  }
}
```

Launch Claude Code from `packages/api/` and the entry `../shared` resolves to `packages/shared/`, one level up and across from the launch directory.